**An empty `thinking` string**

A thinking block with an empty `thinking` string is normal in a Claude Messages API response, because the text of Claude's reasoning is hidden by default. A request to `claude-opus-5-6` with `thinking` set to `{"type": "adaptive"}` can return that block with its signature, followed by a `text` block that holds the answer:

```json
{
  "content": [
    {
      "type": "thinking",
      "thinking": "",
      "signature": "EosnCkYICxIMMb3LzNrMu..."
    },
    {
      "type": "text",
      "text": "**Apply the 25% discount first, then the $15 coupon.** You'll pay **$81.00**. ..."
    }
  ]
}
```